A platform engineer at a property-management company keeps an internal table of the Claude features in use, with a column for each data-handling status. The newest row is for a maintenance agent that chats with building managers while slow contractor-scheduling calls complete. He wonders whether each part of the agent product needs its own HIPAA entry.

The agent uses async tools in Claude Managed Agents, a beta feature that lets conversation continue while tool calls run. It is enabled per session with `async_tools` set to `{"type": "enabled"}` and needs the `managed-agents-2026-04-01` beta header.

Its HIPAA status is not eligible. The same status applies to all Managed Agents sub-features, so one entry covers them all, and turning async tools off for a session does not change it. He can write "not eligible for HIPAA" once for Managed Agents as a whole.